Voice dictation in Claude Code streams recorded audio to Anthropic's servers for transcription, and it can fail behind a TLS-inspecting proxy. The thing to check for in that setup is a certificate error, for example `unable to get local issuer certificate`. Do this check when you're behind a proxy and dictation reports `Dictation error: WebSocket error:` or `Dictation error: Couldn’t connect to the speech service`.